Show notes for a history podcast come from an agent on the Claude API that reads linked articles, edits draft files and pulls episode lengths from the studio's own catalog. Its developer has written one reply function and plans to call it after every tool that Claude uses.

That function should run only for client-executed tools, the ones whose code runs in the application. For those, the application returns the output in a `tool_result` block. The group consists of user-defined tools, such as the catalog lookup, and the Anthropic-schema tools `memory`, `bash`, `text_editor`, `computer` and `browser`. Draft edits through `text_editor` belong here.

Reading articles with `web_fetch` is different. It is a server tool, as are `web_search`, `code_execution` and `tool_search`. Anthropic runs these, and the application never constructs a `tool_result` block for any of the four.